**Q: A security scanner only reads code, so I can add the Claude Security GitHub Action to a repository where I don't know everyone with push access. Correct?**

No. The Claude Security plugin's CI documentation says to use the action only where you trust everyone who can push. The scan is not limited to reading: it can run the pull request's code, and text in a pull request can steer what the scan does. Push access also carries powers over the check itself. Anyone who can push can edit the workflow, use the workflow's model credential, and pass the check. The plugin's SECURITY.md file is the reference that the documentation points to on this trust requirement.